**Running a Claude Code hook only for certain tool calls**

Suppose a Claude Code hook should fire for git commands or TypeScript edits instead of every Bash or Edit call. Permission rules such as `"Bash(git *)"` and `"Edit(*.ts)"` express those filters, and the handler field that holds them is `if`.

The filter has an event restriction. It works under `PreToolUse`, `PostToolUse`, `PostToolUseFailure`, `PermissionRequest`, `PermissionDenied`, and `PreSkillShellCommand`. Placing it on a handler for a different event, such as `SessionStart` or `Stop`, prevents that hook from running, so a hook that stays silent on such an event may have a stray `if` to remove.